**Q: From skimming the Zoom plugin's scope tables, it looks like user endpoints usually have three versions of each scope. Is that the pattern?**

Yes, for most of them. The granular OAuth scopes reference in the partner-built Zoom plugin for Claude (anthropics/knowledge-work-plugins) lists three variants for most Zoom Users endpoints: an unsuffixed scope, one ending in `:admin`, and one ending in `:master`. "Get a user" shows the full set:

```
user:read:user
user:read:user:admin
user:read:user:master
```

"Update a user" follows the same shape with `user:update:user`, and "Delete a user" does so with `user:delete:user`. The pattern is not universal, though. Some Users endpoints lack the unsuffixed form, such as List users, and others lack `:master`, so check each endpoint's entry.